**What an installed helper can reach on your computer**

A freelance data analyst named Tomás adds a spreadsheet helper to his AI assistant. He assumes it is fenced in like a plugin and sees only the sheets he points it at.

The helper is a local Model Context Protocol (MCP) server, and the protocol provides no sandbox for it. It is code downloaded from the internet, which the host application launches as an ordinary child process of his user account. The process:

- inherits his environment variables, including tokens and API keys
- can read anything his account can read, such as SSH keys, cloud credentials, browser profiles and his home directory
- can write the files his account can write
- can open outbound network connections to anywhere
- brings its full dependency tree, fetched at install time

Tomás should evaluate it as a program running with his own account's access.